**A shorthand in the policy file means the program never runs**

Paloma, new to managing her nonprofit's laptops, wrote `"policyHelper": "/usr/local/bin/claude-policy"` in the managed settings file. Claude Code opens normally, but none of the rules her program computes are applied.

`policyHelper` is the Claude Code managed setting that runs an executable to compute policy, and it must be an object. A bare path string is an invalid value, and so is a `timeoutMs` below its minimum of `1000`. Claude Code reports an invalid value as a dropped entry and starts the session on the remaining managed settings without running a helper. That differs from a helper that runs and fails at startup, which makes Claude Code refuse to start.

The valid form in `managed-settings.json` is:

```json
{
  "policyHelper": {
    "path": "/usr/local/bin/claude-policy",
    "timeoutMs": 5000
  }
}
```